Durations and easings fall under motion, elevation levels under shadows, and radius and width under borders. Scale and component padding belong to spacing; scale, weights and line heights belong to typography; and brand, semantic and neutral values belong to colors. Those six groups are the design token categories, tokens being the atomic values behind a visual language, as set out by the design-system skill in Anthropic's Design plugin.